MCP servers in the same namespace as the Helm release lose their default allowance as soon as you list any server in the egress policy of the Claude Enterprise MCP tunnel chart. They must then be listed too, either by labels or by IP range:

```yaml
- {labels: {app: docs-mcp}, namespace: docs, port: 8080}
- {cidr: 10.0.12.7/32, port: 9000}
```

This matters only with `networkPolicy.egress.enabled: true`; an install that doesn't use the policy leaves out `networkPolicy`. The list's key is `networkPolicy.egress.mcpServers`.